Team plans came first and Enterprise plans were set to come afterward: that was the rollout order Anthropic gave on September 24, 2026. The capability being released allows a member of a Slack channel to have Claude draw on connectors from that member's own Claude account. It is known as personal connectors, a feature of the beta product Claude Tag.